A food bank's director intends to spend three weeks writing a federal application and to set up the online account for uploading it a couple of days before the deadline.

That plan matches the bad example in the grant-rfp-writer skill, part of Anthropic's small-business plugin. The skill's gotchas file warns that registering with SAM.gov and several agency systems takes days to weeks. It calls a finished, winning proposal that cannot be uploaded "the most avoidable loss in this work" and says it happens every year.

The remedy is to check portal status during the go/no-go, the review that decides whether to bid, and to do it before the go decision is made. If registration will not complete in time, the outcome is a no-bid, with a note to register now for the next cycle. The director should therefore confirm the food bank's registration status before writing anything.